Some members of a Claude Platform organization can act in every workspace without ever being added to one. Those who can manage settings and members across all workspaces have Workspace Admin access, which comes with being an organization admin. Those who can view billing information across all workspaces have Workspace Billing access, which nobody can grant by hand and which follows from the organization billing role. This automatic carry-over is called role inheritance.